**The Claude API Rust SDK and its built-in retry behavior**

The official Rust SDK for the Claude API, published as the `anthropic` crate and currently in beta, retries failed requests itself. Because that behavior lives inside the SDK, a project doesn't need its own loop around each call to get retries. What the calling code still writes is the error handling: when a call returns an `anthropic::CallError`, the program inspects the variant and, for API errors, the `ApiErrorKind` from `kind()`, then decides whether to report the failure or pass it up.